Once your endpoint has answered `2xx` to an encryption key event from Claude API organization webhooks (beta), find out the key's state yourself, whether the event was `external_key.failed` or `external_key.recovered`. Take the key's ID from `data.id` and authenticate with an `org:admin` token or an Admin API key. A `status` of `failure` leaves two paths: follow the `error` message and repeat the call when it tells you to try again, or otherwise move to troubleshooting for customer-managed encryption keys (CMEK). The call is:

```
POST /v1/organizations/external_keys/{external_key_id}/validate
```